**Which file answers which question in an eval hill-climb**

Four questions come up while iterating on a Claude-powered app against a fixed eval with `/claude-api hillclimb`. Where the loop stands and how the report is configured can be read from `_state.json`. How a case scored on one repetition (rep) is a single row in `results.jsonl`. A variant's header information, which is optional, belongs in `summary.json`. What was actually said during one rep of one case is preserved verbatim in `traces/<id>_rep<k>.json`. All four have fixed shapes. A developer who already has a results layout from an earlier eval can keep it, provided each run yields the transcript, `model`, `usage` and grades.